Inference hooks are restricted to Claude Enterprise organizations. The feature hands each governed prompt to the organization's AI security server, an HTTPS service that returns an allow or deny verdict, and it does so before Claude runs inference. Setup is restricted as well: it calls for the `organization:manage` permission in claude.ai. Two roles hold that permission, Owner and Primary owner, so a member in any other role can't configure the hooks.